**Which pieces of Claude Managed Agents have Terraform resources, and where do they get created?**

The Anthropic Terraform provider covers the durable setup, which you create once and which lasts across sessions:

- Agents: `anthropic_beta_agent`
- Environments: `anthropic_beta_environment`
- Vaults and their credentials: `anthropic_beta_vault`, `anthropic_beta_vault_credential`
- Skills: `anthropic_skill`
- Memory stores and memories: `anthropic_beta_memory_store`, `anthropic_beta_memory`
- Scheduled deployments: `anthropic_beta_deployment`

They are set up in the workspace that the provider acts in. On the Claude API, the credential determines that workspace and `workspace_id` only checks it, except for an organization-scoped personal or service account key, which acts in the workspace `workspace_id` names. Types with `beta_` call beta APIs, and availability differs by cloud platform.